**Our team doesn't use the products that come pre-configured in the Data Analyst plugin from anthropics/knowledge-work-plugins. I assume that means we're stuck with whatever is in `.mcp.json`?**

No. The plugin's CONNECTORS.md describes plugins as tool-agnostic, meaning that their workflows are written in terms of categories of tool, such as data warehouse, notebook and product analytics, and not in terms of specific products. The `.mcp.json` file does pre-configure particular MCP servers (the servers through which tools are connected), but those aren't the only ones allowed. According to CONNECTORS.md, any MCP server in a given category works. A team whose notebook or warehouse differs from the pre-configured one can connect an MCP server from that same category.